**`anthropic/requiresUserInteraction` on one-tap approval surfaces**

The `anthropic/requiresUserInteraction` annotation, which an MCP server sets to `true` in a tool's `_meta`, also changes how approval looks on surfaces that normally offer a one-tap approve action. Remote Control and applications built on the Agent SDK are examples of such surfaces. For a marked tool, Claude Code withholds the one-tap action and displays the tool's full permission prompt, so approval comes from a person answering that prompt.